**Working from a café and Claude says my network isn't allowed into our company's organization. I'm just a regular user. What are my options?**

Your organization has the IP allowlist (beta) turned on, and the café's address isn't on the list. You have two ways forward.

First, reconnect from a listed network. Join your office network or VPN, then click **Try again** on the blocked page. If there is no **Try again** button, reload the page instead.

Second, ask someone to add your address. An admin or owner who is on a listed network can do that. In a Claude Enterprise organization it must be an owner or primary owner, because admins there can't change the list. List changes can take up to 15 minutes to apply.